Turning on risk detection for all agents is a best practice on self-hosted Claude Managed Agents servers. Risk detection has Claude Haiku 5.5 review agent sessions daily for risky behavior, and setup includes choosing the agents that it covers. When you turn it on for all agents, the ones you create later are reviewed automatically.